**`content[j] (image) removed` and `media_stripped`**

`content[j] (image) removed` is the line that the request diff script `prefix_diff.py` prints for `media_stripped` (kind `blocks_removed` or `blocks_modified`). This preserved thinking break on the Claude API arises when images or documents in earlier turns are dropped, downsized or replaced by a placeholder, invalidating the history before replayed `thinking` blocks. Client media caps and resizing of stored turns cause it. Downscale at ingestion. If a user-turn cap is unavoidable, strip deterministically to cap-minus-headroom, accepting each crossing as an edit.